A Team Owner may worry that one busy project could use up the whole team's monthly Claude API credit. The concern is reasonable, since the pooled balance on a Team plan is open to anyone with an API key in the linked Claude Console organization. To cap what a given project or teammate can consume, the control to use is workspace spend limits in the Claude Console.